The first time an application sends Claude a prompt such as "Please summarize this" with a long text, there is no saved work to draw on, so Claude processes the input and stores the result in a cache. When a later request repeats that exact content while the cache is still alive, Claude retrieves the stored result rather than redoing the processing. This pattern of writing first and reading afterward is how prompt caching operates.